**The `size_bytes` field of Get artifact metadata**

`size_bytes` appears in the response of the Claude API compliance endpoint `GET /v1/compliance/apps/artifacts/{artifact_version_id}`. It is a number, and it gives the size of the artifact content in bytes once that content is encoded as UTF-8. The unit is bytes rather than characters, and the value is available even though this endpoint does not return the content body.